**Reading order for `git diff`**

`git diff` shows what an unsupervised Claude Code run changed, and there is a recommended order for reading it. Begin with the files that were part of the plan for the task. Once those are read, look for anything outside the plan. The second pass matters because a run that nobody watched can touch a file you did not expect, and Claude's summary of the work won't reveal that.